`Try again shortly.` and `Try again later.` end different 503 messages on the Compliance API endpoints for local sessions (sessions run on users' machines), and they call for different handling. Two bodies end in `Try again shortly.`: the unavailable index and the unavailable captured content. Retry those with exponential backoff and leave the `page` cursor unchanged, because the failed request returned no data. The retention overrides body ends in `Try again later.` and can persist for an extended period, so do not hold a paginated walk open for it.